A nonprofit's grant-writing helper answers questions about a long PDF of funder guidelines. Staff want to flip to the right sheet of their printed copy, so the developer asked Claude to end each answer with "see p. N" and scrapes that with a pattern match.

The Claude API's citations feature returns page references as structured data. In the C# SDK, a PDF document with `Citations = new CitationsConfigParam { Enabled = true }` on its document block produces `CitationPageLocation` citations. Each one exposes `CitedText`, `StartPageNumber` and `EndPageNumber`:

```csharp
foreach (var block in response.Content)
{
    if (!block.TryPickText(out var text)) continue;

    foreach (var citation in text.Citations ?? [])
    {
        if (citation.Value is CitationPageLocation p)
            Console.WriteLine($"{p.CitedText} (pages {p.StartPageNumber}-{p.EndPageNumber})");
    }
}
```

The `?? []` is needed because `TextBlock.Citations` is null on blocks that cite nothing. Calling `TryPickCitationPageLocation` is the alternative to inspecting `.Value`.